"Where does this show up?" is a fair response from anyone told that their Claude API eval has a problem. The auditor can answer it in advance by naming the transcript line that displays the issue, the ID of the affected case, the function involved, or the file that contains it. Those four pointers are the kinds of evidence that anchor an eval audit finding.